**My UI shows "calling get_weather" the moment Claude begins a streamed tool call, but the city field is always blank. Am I looking in the wrong place?**

You're looking too early. On the Claude Messages API, the `content_block_start` event for a `tool_use` block contains `input: {}`, an empty placeholder with no arguments in it. The city comes later, spread across `input_json_delta` events, each holding a `partial_json` string fragment. Join those fragments in order and parse the joined string when the block closes at `content_block_stop`. Only then do you have the complete input to display. The sequence is identical whether or not the tool sets `eager_input_streaming` to enable fine-grained tool streaming. With that field set to `true`, though, the fragments are unvalidated, so guard the parse.